A recruiter at a small staffing agency works in Claude most of the day and keeps running into the same gap: she knows a candidate's name and employer but has no address to write to. She wonders whether anything in the Claude marketplace is built for finding and checking email addresses.

Tomba MCP Server is a plugin listed in the Claude marketplace for that kind of work. Its one-line description reads "MCP server for Tomba email finder and verification API." The description fits her need on both counts, since it names finding an email address and verifying one. The API behind the plugin is Tomba.io's, and the server's tools include email_finder and email_verifier.

To get it, she opens the listing at https://claude.com/marketplace/plugins/tomba-mcp-server and selects "Add to Claude," a link that opens in a new tab.